The Campaign Monitor plugin for Claude builds draft emails with tools that share the prefix `draft_campaign_`. They include:

- `draft_campaign_create`
- `draft_campaign_get_branding`
- `draft_campaign_get_email_summary`
- `draft_campaign_update_global_styles`
- `draft_campaign_update_section_style`
- `draft_campaign_remove_block`
- `draft_campaign_finalise_email`

Each of four block types (button, image, social links and text) also has an add tool and a replace tool. For text blocks, the pair is `draft_campaign_add_text_block` and `draft_campaign_replace_text_block`.